**`trigger_type` (query parameter of List Deployment Runs)**

`trigger_type` filters the results of `GET /v1/deployment_runs` by what started each run. The endpoint belongs to Managed Agents, a beta feature of the Claude API. The parameter is optional and accepts two values: `"schedule"` for runs fired by the deployment's cron schedule, and `"manual"` for runs started by creating a session directly against the deployment. If it is omitted, all runs come back.

```
GET /v1/deployment_runs?trigger_type=manual
```